Three subdirectories of `claude-code/` in the GitHub repository anthropics/claude-code-playground each cover one piece of Claude Code configuration. `claude-code/hooks/` holds hook examples. `claude-code/claude-md/` holds real `CLAUDE.md` files with commentary. `claude-code/settings/` holds `settings.json` examples. All three come from the Anthropic DevRel team, and the directory's README calls them personal setups shared as-is, not recommendations.